`max_iterations` caps how many times the example Python SDK agent loop for Claude's computer use tool calls the API, and its default is 10:

```python
def sampling_loop(model: str, messages: list[MessageParam], max_iterations: int = 10):
    for _ in range(max_iterations):
        ...
```

Reaching the cap is one of two exits. The other is task completion, when Claude responds without requesting any tools. The cap is a safeguard against infinite loops, which could result in unexpected API costs.